Keeping a teardown trap alive is one reason a wrapper script in a Claude Code self-hosted environment (public beta, Team and Enterprise plans) may have to run the session's Claude Code child in the background. The child still needs stdin, which carries token rotations and session-end signals from the runner. The wrapper copies stdin aside, feeds the copy to the backgrounded child, records the process ID, sets the trap, and waits. The copy lives on file descriptor 9:

```bash
exec 9<&0
"$CLAUDE_RUNNER_CLAUDE_BIN" "$@" <&9 9<&- &
CHILD=$!
trap 'teardown' EXIT
wait "$CHILD"
```